A coding tutor for Python learners should draw on two chosen sites only. Its developer wrote "please search only these websites" in the prompt and strips stray links from answers afterwards.

The Claude API offers domain filtering for this. Server tools that access the web, such as web search and web fetch, take two parameters that control which domains Claude can reach: `allowed_domains` lists the permitted ones, and `blocked_domains` lists the excluded ones. Each is a field on the tool object itself:

```json
{
  "type": "web_search_20250305",
  "name": "web_search",
  "allowed_domains": ["example.com", "docs.python.org"]
}
```

A request may carry one of the two lists, never both. The tutor has a short set of approved sites, so the allow list suits it. A product that wants the open web minus a few sites would send `blocked_domains` in its place.